Binti Form and Case Note Completion is a Claude-powered feature from the child welfare technology company Binti. Social workers record family meetings or upload handwritten notes, and they receive AI-drafted documentation that is ready for review. According to Anthropic's customer case study, workers can upload recordings immediately after home visits, even from their cars, and return to the office with drafts already prepared.